Leeward Product Management Toolkit is a plugin listed in the Claude marketplace on claude.com. It provides three kinds of components, namely skills, commands and agents, and all three are aimed at product management, which its listing abbreviates as PM. The listing describes the plugin as serving "the whole job" of product management, so the claim of full coverage is the listing's own description of what the toolkit offers.